**I thought `MessageParam::user` only took a string. How would I attach a photo to my question in Rust?**

It takes more than a string. In the Anthropic Rust SDK (beta), `MessageParam::user([...])` also accepts an array of content blocks, and the array can mix kinds. Convert each image or document block with `.into()`, and write the text part with `ContentBlockParam::text(...)`:

```rust
let question = MessageParam::user([
    ImageBlockParam::from_url("https://example.com/photo.jpg").into(),
    DocumentBlockParam::from_file_id("file_abc123").into(),
    ContentBlockParam::text("How do these compare?"),
]);
```

The image and the document each end in `.into()`, and the text block doesn't. The result is a single user message for Claude, which you pass to the request builder with `.messages([question])` just as you would a plain text message.